An in-house deal lawyer is asked to paper the board's approval of a new loan facility. He wonders whether adapting an old approval is enough or whether an outside firm should look.

The written-consent skill in the corporate-legal plugin of Anthropic's claude-for-legal repository places this under "Review flag — major one-off, outside counsel prudent". The category covers:

- M&A transactions (acquisition, merger, asset purchase, investment)
- A new financing round or debt facility
- Equity issuance to a new investor
- A change-of-control provision or trigger
- Approval of an agreement that itself requires board approval under the company's charter or stockholder agreements
- Dissolution, winding down or bankruptcy filing
- A material real estate transaction
- Any action that will appear as a board approval exhibit in a future financing or M&A data room

His debt facility matches the second item, so the skill recommends outside counsel review before circulation.